**Q: My parser treats `status` as a plain string in the response from activating External Storage on the Claude API. Is that right? And where do the bucket details show up?**

A plain string is the wrong shape. In the example response of the beta Activate External Storage method, `status` is an object with a `type` field, so read `status.type`. The example value there is `"pending_configuration"`. Bucket details sit in `provider_config`, which for an AWS bucket carries `account_id`, `bucket_name`, `region` and `type` set to `"aws"`. These are the two parts of the returned `BetaExternalStorage` object:

```json
{
  "provider_config": {
    "account_id": "111122223333",
    "bucket_name": "acme-safety-retention",
    "region": "us-east-1",
    "type": "aws"
  },
  "status": {
    "type": "pending_configuration"
  }
}
```